**Welcome letter to a new engineer on the explanations team**

Our team owns the "How did Claude get this?" area under each reply in the product. Here is the background you need for your first week.

The area is fed by thinking summaries from the Claude API. When a request sets `display` to `"summarized"` within the `thinking` parameter, we can stream a summary of Claude's thinking before the answer, and customers can follow how the result was reached. This is a stable feature. It is also eligible for zero data retention (ZDR), with the caveat that restrictions apply to Covered Models.

You will be asked which models we can route to. Supported Opus and Sonnet models exist too, but our tickets mostly concern the other three families. For Haiku, the supported IDs are `claude-haiku-5-5` and `claude-haiku-4-5-20251001`. Fable offers `claude-fable-5`, `claude-fable-5-1` and `claude-fable-5-2`. Mythos offers `claude-mythos-preview`, `claude-mythos-5`, `claude-mythos-5-1` and `claude-mythos-5-2`.

When you first watch a stream, the summary may look jerky. Thinking can be delivered in big chunks with pauses between them, so please don't file that as a bug.

In our Python code you will see `content_block_delta` events split two ways. A `thinking_delta` supplies `delta.thinking`, which goes to the explanation area, and a `text_delta` supplies `delta.text`, which goes to the reply. Some replies have no explanation at all, because any of these models can skip thinking and begin the stream with text.